The Caffeine connector for Claude names its chat and session tools with the prefix `caffeine_chat_`. Among them are these ten:

```
caffeine_chat_start_session
caffeine_chat_resume_session
caffeine_chat_detach_session
caffeine_chat_watch_session
caffeine_chat_send
caffeine_chat_reply
caffeine_chat_submit_form
caffeine_chat_session_status
caffeine_chat_session_transcript
caffeine_chat_tail
```

The list above is not the full set under that prefix. Caffeine is an AI app builder, and its Claude marketplace listing says Claude can refine an app by conversation and follow live build sessions.